**Q: `skills/list` came back empty. Safe to mark that server as having no skills?**

No. Under SEP-2640, the MCP Skills Extension proposal created on 2026-04-23, hosts MUST NOT treat an empty or partial listing as proof that a server has no skills. A server whose skill catalog is large, generated on demand, or otherwise unenumerable MAY return an empty or partial `skills/list` result.

Such a server can still serve skills, which are directories of agent instructions with a `SKILL.md`. If a URI reaches you through the server's instructions, another skill, or the user, `resources/read` reads it directly and `skills/get` returns its entry, even though the listing omitted it. SEP-2640 is Final and does not reflect later protocol changes, so the current MCP specification takes precedence.